An analyst at a food distributor reads the reports that her company's long-running agent produces. Each part is accurate, but the report never links the supplier findings to the pricing findings, which were handled by different helper agents.

Anthropic's October 22, 2026 article "Building agents: When to fold subagents into your main agent loop" argues that shared context produces better answers. For longer-running agents, Anthropic wants the context from several different tasks to sit in the main context window. An agent that has seen the result of each earlier step can connect those results, which leads to richer outputs and better insights than a set of summaries handed back by subagents (agents with their own context window, tools, and instructions). Keeping the work in one loop also means fewer context windows and fewer lossy handoffs, where detail drops out as information passes between agents.